Hana capped her Python agent loop at a small number of rounds to keep runs short. Since she added saved notes to her Claude-based reviewer, she worries the loop will stop before any review text appears.

When an agent uses Claude's memory tool (`memory_20250818`, files under `/memories`), memory operations take up turns of the conversation loop. The second session of the Claude Cookbook memory tutorial (May 22, 2025) ran Claude Sonnet 4.6 through its `run_conversation_loop` function with `max_turns=5`. Turns 1 to 3 were memory tool calls only: `view /memories`, `view /memories/review.md`, and `str_replace /memories/review.md`. The review arrived on turn 4, followed by another `str_replace`, and the corrected code arrived on turn 5.

In that run, a limit of three turns would have covered only memory calls. Hana should count memory calls when she chooses her turn limit.